Six tools come with the Claude marketplace plugin for creating, deploying, managing and securing websites on Netlify. Five have names ending in `-services`: `netlify-user-services`, `netlify-deploy-services`, `netlify-team-services`, `netlify-project-services` and `netlify-extension-services`. The remaining one is `netlify-coding-rules`, which heads the list. All six appear under the Tools heading on the listing for the plugin called Netlify, at claude.com/marketplace/plugins/netlify.